Producing web designs that work on every device, without repeated rounds of guessing and fixing, is the subject of a piece that appeared on claude.com on October 10, 2025. A responsive design is one whose layout adapts to the size of the viewport it is shown in. Anthropic's piece shows how Claude can generate such designs, covering both the Claude apps and Claude Code, a command-line tool. Its title is "Build responsive web layouts".